`device:read:admin` is a Zoom classic OAuth scope under the Device heading, and its description is "Manage device". The classic-scopes reference in the partner-built Zoom plugin for Claude (anthropics/knowledge-work-plugins) associates five APIs with it, all of them List or Get calls: List devices, Get device detail, Get Zoom Phone Appliance settings by user ID, Get ZPA version info and Get ZDM group info.